Three questions are on a medicinal chemist's list for a fibrosis program: which molecules are known to be active, which biological targets deserve priority, and what has already been tested in patients.

Anthropic's Bio-Research plugin has an MCP server for each question. MCP servers are the plugin's data sources and tools, and each carries a category placeholder written with `~~`.

For molecules, deepsense.ai provides a bioactive drug-like compound database under `~~chemical database`. For targets, OpenTargets handles drug target discovery and prioritization under `~~drug targets`. For studies in patients, the NIH/NLM clinical trial registry is available under `~~clinical trials`, and this server also comes from deepsense.ai.

So two of the three servers the chemist needs share a provider, deepsense.ai, while target work goes through OpenTargets.